To report a finished tax calculation, a bookkeeping app pastes the figures into a chat message that pretends to come from the user. The developer wants the figures tied to the tool call that started the job.

Async tools on the Claude Messages API handle this. The app first answers the slow call with a `tool_result` whose `status` is `"running"`. When the job finishes, it sends a late result: another `tool_result` block with the earlier call's `tool_use_id`, added to the next `user` message. That message can also answer Claude's call to the `wait` tool, which must be declared in `tools`:

```json
[
  { "type": "tool_result", "tool_use_id": "toolu_02", "content": "A result arrived." },
  { "type": "tool_result", "tool_use_id": "toolu_01", "content": "Job 41 finished. Quarterly tax due: 3,210.00" }
]
```

The second block is the final result, so it needs no `status` field. Async tools need no beta header of their own.